Paging code written for the Activity Feed's `after_id` and `before_id` does not carry over to the directory, project, and session endpoints of the Claude Platform Compliance API. Organizations, users, roles, role permissions, groups, group members, projects, project attachments, local sessions, remote sessions and session messages all advance with an opaque token. When it is malformed, the result is status 400, type `invalid_request_error`, and wording that differs by endpoint. That token travels in the `page` parameter.